**No POJO on my side, since the schema comes from a config file. After Claude answers through the Java SDK, how do I read the fields?**

Parse the text into a Jackson tree. With structured outputs and a raw schema, the JSON sits in a text content block, so Anthropic's Java example streams the content, keeps the first text block, and takes its `String`. That string goes to `new ObjectMapper().readTree(json)`, which gives you a `JsonNode` with no class required.

```java
import com.fasterxml.jackson.databind.JsonNode;
import com.fasterxml.jackson.databind.ObjectMapper;

String json = client.messages().create(createParams).content().stream()
    .flatMap(contentBlock -> contentBlock.text().stream())
    .findFirst()
    .orElseThrow()
    .text();

JsonNode result = new ObjectMapper().readTree(json);
```

`createParams` is your `MessageCreateParams` with the output config attached. Both `ObjectMapper` and `JsonNode` live in `com.fasterxml.jackson.databind`.